**Q: A colleague said the calibration template in Anthropic's HR plugin targets an even split, with a third of the team in each rating. True?**

A: No, the template's targets put most of a team in the middle rating. The calibration template of the `performance-review` skill, in the human-resources plugin of anthropics/knowledge-work-plugins, has a Rating Distribution table that sets your team's count and percentage beside a Company Target column:

```markdown
| Rating | Count | % of Team | Company Target |
|---|---|---|---|
| Exceeds Expectations | [X] | [X]% | ~15-20% |
| Meets Expectations | [X] | [X]% | ~60-70% |
| Below Expectations | [X] | [X]% | ~10-15% |
```

The template's figures are approximate ranges: about 15-20% Exceeds Expectations, about 60-70% Meets Expectations and about 10-15% Below Expectations.